`expires_in_seconds` on a Claude Files API upload sets when a file expires, but it is not a guaranteed-deletion control. After the expiry, a Messages API request that references the file fails. That outcome should not be read as a promise that the file has been deleted. Setting an expiry on an upload gives no guarantee of deletion.